**An error that blames two things at once**

Noor, a technical writer, started Claude Code and shut her laptop lid to walk to a meeting. On reopening it she found this about an MCP server she uses (the server's name appears in place of `<name>`):

```text
MCP server "<name>" connection timed out. Your computer went to sleep or its clock changed while connecting.
```

She never touched the clock and wonders why it's mentioned.

The message reports two findings. The connection to the MCP server timed out, and Claude Code found that the system clock jumped forward during the attempt. Claude Code can't tell whether the computer slept or its clock was set forward, so it names both possibilities. Noor's closed lid fits the first. This wording appears from v2.1.307 on. She connects again and keeps the laptop awake until the attempt finishes.